**Is there an outcome-specific way to know when to stop reading events, or does my existing check still work?**

Your existing idle check is the right one. In Claude Managed Agents (beta), the drain loop, which consumes a session's event stream until the session is done, uses the same exit condition whether or not you sent a `user.define_outcome`. In TypeScript syntax, inside the loop:

```typescript
if (event.type === 'session.status_idle' && event.stop_reason?.type !== 'requires_action') {
  break;
}
```

The first half waits for the session to go idle. The second half keeps the loop alive when the session is only waiting on you. Outcome events such as `span.outcome_evaluation_end` appear on the same stream and are useful for reading results, but they shouldn't be the sole exit gate.